**We store conversations in a database and rebuild `messages` on every request. Do we need to decode the advisor's encrypted blob before sending it back?**

No decoding is needed on your side. For the advisor tool (beta on the Messages API, header `advisor-tool-2026-03-01`), save every `advisor_tool_result` block and replay it in later requests exactly as the API returned it. That applies equally to plaintext `advisor_result` content and to encrypted `advisor_redacted_result` content.

When an encrypted block comes back, the server decrypts it for the executor, which is the model handling your request and following the advisor model's guidance. Your storage layer only has to preserve the block faithfully: keep `tool_use_id`, `content.type` and `encrypted_content` (or `text`) unchanged, alongside the rest of the assistant content.